**Q: EUDR compliance plugin: what happens when I send a supplier request?**

A supplier request creates a link, and that link lets its holder submit data. The Claude marketplace listing for the EUDR compliance plugin names this among the tools that do more than read. Its wording is that "a supplier request creates a link that lets its holder submit data", so the ability to submit is described as belonging to whoever holds the link. The plugin supports work under the EU Deforestation Regulation (EUDR), and one of its listed jobs is finding missing Article 9 information per supplier.